A **Chat + Claude Code** seat gives a member access to Claude Code, and in an organization with the HIPAA configuration applied, moving someone to it from a **Chat** seat calls for a backup first. Ask members to back up local work before granting Claude Code access in this or any other way. Once they have access, their computers can permanently delete work that has been idle for 30 days, or for the cleanup period that's set.